The IT director of a county government heard from a colleague that agencies were getting a price cut on Claude through a deal with the General Services Administration (GSA). He assumed a county wouldn't qualify and nearly left it out of his planning.

His assumption was wrong. The GSA agreement that Anthropic announced on October 27, 2026 gives government agencies 40% off Claude Enterprise, Claude for Government, and the Claude API, and the discount extends to state, local, tribal, and territorial governments. A county is a local government, so it falls within that list. The same reach covers a state department, a tribal government, or the government of a territory that wants to buy one of those three Claude products.